The engineer behind a library catalog's MCP gateway now sees a signed token on every agent request. As a stopgap she decodes it and trusts the contents, knowing that anyone could forge such a payload.

These are agent identity tokens from self-hosted Claude Managed Agents: short-lived JWTs naming the agent. The gateway must verify each signature against the public keys that the server's operator publishes.

The key set lives at `<issuer>/.well-known/jwks.json`. With the issuer `https://agents.example.com`, that is `https://agents.example.com/.well-known/jwks.json`. If the Managed Agents server sets `jwks_uri`, fetch the key set from that URL instead.

Read `kid` from the token's header and pick the key whose ID matches it. For an RSA key, the algorithm is `RS256`. A request whose signature doesn't verify under that key gets refused. Verification is one required check, and the token's claims and an access rule for the agent must pass too.